Tunnel hostnames identify the servers behind an MCP tunnel on Claude Platform (research preview). Every Model Context Protocol (MCP) server you expose receives one under your tunnel domain, in a form like this:

```
docs.<your-tunnel-domain>
```

A hostname can be used in two ways. You can attach it to an agent in the Claude Console, or you can pass it to the Messages API through the MCP connector.